Separating protected health information (PHI) from safeguarded traffic on Claude Platform on AWS happens at the organization level. PHI workloads run in their own organization with HIPAA readiness enabled. Holding a Business Associate Agreement (BAA) doesn't make an exception, since the agreement doesn't extend to the feature in question and the feature isn't HIPAA-eligible. For that reason, no PHI is to be sent to any workspace using Enterprise Frontier Safeguards (EFS), which is in beta.